A vending-machine operator runs two Claude reporting jobs with two different credentials. One has just stopped with a complaint that it ran out of time, and the developer wonders whether the other has a deadline coming as well.

The prefix of each key answers that. On the Claude Platform Compliance API, this 401 `authentication_error` applies to Console Admin API keys (`sk-ant-admin01-...`) whose expiration date has passed:

```text
API key has expired.
```

The fix is to create a new key and move the job to it. Compliance Access Keys (`sk-ant-api01-...`) are not created with an expiration date, so if the second job uses one, it has no such date ahead. It can still get a 401 for other reasons: `API key has been deactivated.` when it is disabled or deleted, or `API key is invalid.` when the value sent matches no usable key.